`requires_action` as the stop reason on an `idle` session, with no error event and appearing shortly after a self-hosted worker claimed the session, indicates a memory store that could not be mounted. In Claude Managed Agents (beta) the worker fails the work item in that case. Read the worker log, correct the cause on the host, and send a `user.interrupt` event. The session's work returns to the queue, and whichever worker claims it next attempts the mount again.